Among the predefined IAM roles for Claude Models on Google Cloud (Anthropic managed), `roles/claude.user` holds every permission on workspace resources: the read-only set from `roles/claude.viewer` and all the rest. Its display name is Claude User. The additions include `messages.create`, `messages.countTokens`, and `environments.processWork`. With it, an application can send messages, count tokens, create message batches, and upload files without being given the Admin role.